`max_tokens` on a Claude Messages API request also caps the summary written by threshold compaction, the beta feature that summarizes older context at a token threshold. The parameter is spelled `maxTokens` in the Java and PHP SDKs and `MaxTokens` in the C# and Go SDKs. A limit that is too low can leave the summary cut off or missing, and the API returns no error when that happens.